A candle maker wants a site that does more than show photos: it has to track stock, take orders and collect money. Hostinger Horizons, Hostinger's AI website and app builder, covers the selling side. Hostinger integrated Claude with its own internally built e-commerce engine, the backend system that handles inventory, order management and secure payments. Claude generates the site's code from the user's description, and the engine runs those store functions. Anthropic's case study calls this integration the most critical part of the design and says it made Hostinger Horizons the first ever AI-powered coding tool with integrated online store functionality. That "first" is the case study's claim. For the candle maker, it means the generated site can include a working shop.